**Stateful sessions and data retention in Claude Managed Agents**

Deleting a transcript is up to you in Claude Managed Agents: sessions keep state, and their transcripts stay in place until you remove them. Hosting the sandbox yourself and attaching memory stores there doesn't by itself change the retention status of this beta feature. It is not eligible for zero data retention (ZDR), with one carve-out: self-hosted Managed Agents under Legacy ZDR.